# Troubleshooting Managed Agent Sessions on Claude Platform

Managed agents are agent loops that run on Anthropic's infrastructure. A session is one run of an agent, and the environment defines the sandbox it runs in. Code here uses the Python SDK's `client.beta` namespace.

## The agent cannot reach a website

Look at the networking setting of the environment:

```python
environment = client.beta.environments.create(
    name="line-counter-env",
    config={
        "type": "cloud",
        "networking": {"type": "limited"},
    },
)
```

Under `limited`, both the sandbox and the web tools can reach only hosts named in `allowed_hosts`. This configuration names none, which suits a task with no network needs. Add the required host to `allowed_hosts`. Reserve `unrestricted` for an agent that must visit sites you cannot list ahead of time.

## A file the agent wrote is not where you looked

The agent works in Anthropic's container when the environment type is `cloud`, not on your machine. Each session gets a separate sandbox, and the agent's files are written in that sandbox.

## The app reported success, but the work is incomplete

Your code probably treated `session.status_idle` as a finish signal. That event means the agent has halted to wait for input. Read `event.stop_reason.type` to learn why:

- `requires_action`: a tool call needs a response from you.
- `end_turn`: the agent completed its turn, or you interrupted it.

## The connection dropped in the middle of a run

Events are not lost, since the session's event history is kept on the server. Recover in three steps:

1. Open a new event stream for the session.
2. List the past events to see what arrived while you were disconnected.
3. Skip every live event that the list already returned, so that none is handled twice.